**Meta-summarization with Claude**

Meta-summarization, as the Claude Cookbook summarization guide describes it, is a chunking method with three stages. Documents are first broken into smaller, manageable pieces called chunks. Each chunk is then processed separately to produce its own summary. Finally, those chunk summaries are combined into a meta-summary that covers the entire document. The guide's Python example, `summarize_long_document`, follows this order, using `claude-haiku-5-5` for the interim chunk summaries and `claude-sonnet-5-5` for the final combined one.